# Troubleshooting: a scheduled prompt isn't treated as a scheduled run

**Applies to:** applications built on the TypeScript Agent SDK that run prompts on their own schedule.

**Symptom.** Your scheduler sends a prompt, but Claude Code doesn't frame the turn as a scheduled task, or the `fireReason` value you supplied (the token for why the run fired) is gone.

**Background.** `subkind` is a field on a `task-notification` message's `origin` that says what raised the notification, and its values include `scheduled-trigger`, `peer-send-message` and `external-event`. Claude Code sets it when Anthropic servers verified the notification's source or when your application declares a scheduled run. A prompt from your own scheduler relies on that declaration.

**Checks, in order.**

1. *Versions.* The `subkind` field needs Claude Code v2.1.213 or later. Declaring a run needs TypeScript Agent SDK v0.3.280 or later.
2. *The enabling variable.* The session must start with `CLAUDE_CODE_HOST_SCHEDULED_RUN` set to `1` in `env`. Claude Code disregards the declaration in any process launched without it.
3. *Blocking variables.* Look for `CLAUDECODE` and `CLAUDE_CODE_CHILD_SESSION` in the process environment. If either is present, the declaration is ignored even when the enabling variable is set.
4. *The message.* The run's `SDKUserMessage` must leave out `isSynthetic` and carry this origin:

```typescript
origin: { kind: "task-notification", subkind: "scheduled-trigger", fireReason: "scheduled" }
```

5. *The reason token.* Claude Code keeps a declared `fireReason` only when it has between 1 and 32 characters, each a lowercase letter or an underscore. Capitals, digits, hyphens and spaces fall outside that rule, so a value such as `nightly-run` isn't kept and `nightly_run` is.